Priya runs IT for a logistics company with sixty developers. She has been emailing lists of approved add-ons for the team's coding assistant, and people follow the lists unevenly. Some never install what she asks for, and others add whatever they find.

Claude Code has a mechanism for this called managed settings, the policy file or server-delivered policy that every machine in an organization reads. With managed settings, an administrator decides which plugins Claude Code installs and which ones it allows on every machine in the organization. Priya should put her plugin policy there, because most of the organization-level plugin controls take effect only from managed settings.

These settings govern Claude Code specifically. Controlling which plugins members can use in claude.ai and Cowork is handled separately, so Priya's Claude Code policy does not stand in for it.